**How a skill upload must be arranged for a new version**

Files for a new skill version on the Claude API have to share one top-level directory, with SKILL.md sitting at that directory's root. An upload spread across several top-level directories, or one lacking SKILL.md at the root, doesn't meet the requirement. The files go in a `multipart/form-data` body to `POST /v1/skills/{skill_id}/versions` (Create Skill Version), where the array that carries them is the parameter `files[]`, passed in curl as:

```bash
-F 'files[]=@/path/to/file'
```